Once, an automated step at Hana's company dropped a test database that nobody meant to touch. She now writes a Claude Code mod (an add-on that reacts to events through hooks) and wants certain tool calls to go ahead only when a human says yes. If no human is around, she wants the call turned down with her explanation.

Claude Code 2.1.304 (October 19, 2026) added a field for this to the answer a mod gives to the `tool.check` event:

```
decider: "person"
```

With that field in the answer, only two things can approve the ask: the permission dialog, or a callback from the host. Where nobody can be asked, Claude Code refuses the ask and gives the mod's reason. Hana should therefore write a reason that makes sense to someone reading it later, since that text accompanies the refusal.